Ten contacts is the default volume when a request to fill an Apollo.io outreach sequence names no number. Stating a number sets the volume instead, as the 15 does in the sample command below, where the word "into" marks the sequence name:

```
/apollo:sequence-load reload 15 more leads into "Enterprise Pipeline"
```

The word "to" and the arrow "→" also introduce a sequence name. These parsing rules come from the `sequence-load` skill in the partner-built Apollo plugin for Claude Code and Cowork.